`BetaManagedAgentsTextBlockParam` needs no `Type` in a request written with v2 of the Claude API Go SDK (API version `2026-10-21`). A required one-value `Type` field marshals as its one value when omitted, so delete it. On the response side, compare the field with its string value, because the enum constant has been removed.

```go
// Request
anthropic.BetaManagedAgentsTextBlockParam{
	Text: "Hello Claude!",
}

// Response
switch event.Type {
case "agent.message":
}
```